Kwame's transit app has just gained offline maps, and the store images need to show it. He has fresh captures from a test device and last year's screenshot project, and he wants results that a teammate can still adjust afterward.

The skill for this is appscreens, which shares its name with the AppScreens plugin in the Claude marketplace. It produces editable App Store and Google Play screenshots from any of three starting points: real app captures, a repository brief or an existing project. Kwame has two of those, so he could begin from the new captures or from the older project. The uses listed for the skill include screenshot creation, feature-release updates and reference-based redesigns. His offline maps launch is a feature-release update, and because the output is editable, the images can be revised after they are made.